Suppose a user who is answering questions about labor rate and margin pastes an API key into the chat. Claude is to decline it and not echo it back at any point, and the same applies to a password or a token. Rates can be collected in conversation, whereas credentials cannot. The handling follows `shared/secret-config.md` in the Claude for Manufacturing plugin and applies during the commercial rates questions of its `onboarding` skill.